Web search, as a tool on the Claude API, started returning richer SEC filing data on May 18, 2026. The change made it easier to ground financial work in primary sources with citations. Three kinds of work were named as benefiting: financial research agents, earnings analysis, and due-diligence workflows.